Kwame manages content for a regional bike-share service. His boss noticed that the cheerful launch posts and the sober service-outage notice read differently and asked whether the brand had lost its consistency.

The brand-review skill in Anthropic's Marketing plugin separates two ideas that answer the question. The brand voice stays consistent. Tone adapts to context, and the skill defines it this way: "Tone is the emotional inflection applied to the voice."

A launch post and an outage notice are therefore expected to differ in tone while sharing one voice. Kwame can tell his boss that a change in emotional register between those two pieces is normal under this framework. What deserves attention is a shift in voice that feels inconsistent, which is one of the things `/brand-review` evaluates when brand guidelines are configured.